**How range-rollup mode computes values**

Range-rollup mode, enabled by `starting_date` on the Claude API endpoint `GET /v1/organizations/analytics/plugins`, aggregates each row over the whole date range. Addable counters are summed across days. A distinct count is never summed where summing could double-count. Depending on the field, its range value is recomputed exactly over the window, approximate with typical error under 2%, or null. For creation-event counts, whose per-day values cannot overlap, it is a per-day sum that is itself exact. Each field's own description says which treatment applies.